A **Compliance API** toggle that is locked on in the Claude Console's Compliance page has a specific explanation. Safety Cases and Access Transparency each rely on Anthropic's Compliance API, so certain Claude Console organizations get no self-service option for disabling it. Those are the organizations with Enterprise Frontier Safeguards (EFS). For a linked organization, meaning one under a Claude Enterprise parent organization, the API turns on when it accepts the EFS and Enterprise Data Controls terms. Requests about disabling it go to the Anthropic account team or Anthropic support.